An Anthropic spend limit can reset on a "daily", "weekly" or "monthly" window, although some organizations cannot use all three. Within each window, spend is capped at the limit's `amount`. In Terraform, the window length is chosen with the optional `period` argument of `anthropic_beta_spend_limit`, a resource of the Anthropic Terraform provider, as in this pairing of a cap and its window:

```terraform
amount = "50000"
period = "monthly"
```